`/deploy-checklist` is a slash command in Anthropic's knowledge-work engineering plugin that produces a pre-deployment checklist. The checklist is customized to the service being deployed and to what is changing. It covers four things: verifying tests, reviewing changes, checking dependencies and confirming the rollback plan. An example names the service and version after the command:

```
/deploy-checklist auth-service v2.3.0
```